**I assumed MakeBox's Conversations & SMS for GoHighLevel plugin only handles messages, since that's in the name. Would I need something else for contacts or invoices?**

The name is narrower than the reach. The listing for Conversations & SMS for GoHighLevel on the Claude marketplace says the plugin gives access to all MakeBox tools for GoHighLevel, not only conversations. It counts more than 700 actions, and it names contacts, calendars, deals, workflows, invoices, emails, social posts and AI agents among the areas they cover, adding "and more." Contacts and invoices are therefore both on the list of what the plugin reaches, according to the listing, even though the plugin's title mentions only conversations and SMS.